Vasara, a Claude marketplace plugin for Lithuanian and EU legal research, supports four kinds of request according to its listing. A user can look up a court decision by its case number, search by topic, pull specific passages from long documents, or check guidance issued by state authorities and municipalities.